# Review Checklist: Claude Changed a Google Calendar Event Without Asking

Besides answering questions about meetings, attendees, and availability, Claude's Google Calendar connector can add, change, or delete events and respond to invitations. Certain settings allow those actions with no prompt. Work through these checks to find the one responsible.

☐ **Was the conversation in Auto?** New conversations can begin in the **Auto** permission mode. There, a **Needs approval** tool can run unprompted unless an automated check flags the action as risky, and the check doesn't catch every risky action. *Fix:* if the message box has **Permission mode**, switch it to **Manual** (sometimes shown as **Manually approve**). Users of Claude for iOS and Android find it by selecting **+**.

☐ **Was Skip all approvals selected in Cowork?** That option takes away the automated check too.

☐ **Is the tool on Always allow?** Tools that make changes begin at **Needs approval**, but once a tool is moved to **Always allow**, Claude can use it without asking until you change it back. *Fix:* go to claude.ai/customize/connectors/yours, select **Google Calendar**, find **Tool permissions**, and select **Needs approval**. Choose **Blocked** to turn the tool off altogether.

☐ **Did a scheduled task make the change?** Approval mode is set per task. An earlier choice of **Allow for all scheduled runs** also lets subsequent runs use that tool without a prompt. *Fix:* open the task, set it to **Manual**, and clear any approval under **Always allowed**.